A software architect is designing a new messaging service. Years ago she spent months tearing an old encryption method out of a product because it was woven through the code, and she wants the next replacement to be far less painful.

The property she wants is called crypto agility: systems that can swap cryptographic algorithms without major rework. NIST has a paper on crypto agility that covers how to approach a transition to such systems. Anthropic Cybersecurity Lead Michael Moore points readers to that paper in "Seven security projects for defenders to start now," dated December 18, 2026, and calls the transition "a good idea." He raises it as part of his recommendation to accelerate the move to post-quantum cryptography. The architect can read the NIST paper while the design is still open and plan her service so that its algorithms can be swapped later.